JWT authentication is Zoom's legacy method, and the authentication-flows guide in the partner-built Zoom plugin marks it as deprecated. In the guide's flow selection table the JWT row is struck through, and its token lifetime column reads "DEPRECATED — migrate to S2S OAuth". S2S stands for Server-to-Server, the OAuth flow that the guide lists for backend automation, bots and integrations, and which needs no user interaction.